**No teammates with `-p` or the Agent SDK**

Running Claude Code non-interactively with the `-p` flag, or through an Agent SDK session, produces no teammates regardless of whether the experimental team setting is on. Any subagent Claude names in that mode stays a regular subagent rather than launching as a teammate, as it would interactively with the setting enabled. The reason is a requirement of agent teams: spawning teammates takes an interactive session.